Running Claude Code on Amazon Bedrock, or with telemetry turned off, are examples of setups where feature-flag fetching is off. In such a setup, a long job run by a Model Context Protocol server can become an MCP task only in an interactive terminal session on v2.1.317 or later. Apart from that case, what counts outside the cloud is whether Anthropic has enabled MCP tasks for your session type; it has done so from v2.1.304 for GitHub Actions runs, Agent SDK sessions and the terminal CLI.